Google Analytics Skills by PaidSync.ai, a plugin in the Claude marketplace, includes six skills for Google Analytics 4 (GA4). Their names are ga4-key-events-check, ga4-paid-traffic-quality, ga4-property-audit, ga4-results-recap, ga4-tracking-fix and ga4-traffic-drop-diagnosis. Each name begins with the prefix "ga4" and then describes the job, such as checking key events, auditing a property or diagnosing a drop in traffic.